**Q: To pull filtered rows from a Notion table, I post my query to the database ID, correct?**

Not in the version that Anthropic's notion-api skill (claude-tag-plugins repository) uses, `2025-09-03`. There, a database is a container and its data sources own the rows, so the query goes to `POST /data_sources/{id}/query`. The data source ID comes from `data_sources[].id` in the response of `GET /databases/{id}`.

The body is `{filter?, sorts?, start_cursor?, page_size?}`, with every field optional, and the rows come back as page objects. The endpoint also accepts the query parameter `?filter_properties=PROPERTY_ID`, which can be repeated for several properties.